# Worked Example: Matching Documentation Jobs to Promptless Tools

Suppose a team has connected Promptless, a documentation plugin from the Claude marketplace, to Claude. According to the plugin's listing, Claude can then search across every documentation page, read and edit content directly, and ship changes. The listing recommends the plugin for three jobs. Each is paired below with the documentation tools whose names fit it; the pairing is an illustration based on those names.

**A product change has left pages outdated.** The team renames a setting, and older pages still use the former name. Fixing outdated pages after a product change is the first use the listing gives. `search_documentation` fits finding the affected pages, `read_documentation_file` fits looking at one of them, and `edit_documentation_file` fits making the correction.

**New code needs new content.** A developer has just finished a feature that has no page yet. The listing describes this as drafting new content alongside the code it documents, and `write_documentation_file` is the tool whose name matches it.

**The product has outgrown its structure.** Sections arranged for a smaller product no longer suit it. For reorganizing sections as a product grows, the third listed use, `list_doc_collections` and `list_documentation_files` fit surveying what exists before anything is edited or written.

The three jobs together touch all six of the plugin's documentation tools: two for listing, and one each for searching, reading, editing and writing.